**Publisher identification for local MCP servers**

Identifying the publisher is a provenance check to perform before installing a Model Context Protocol (MCP) server on your own machine. It has two parts. First, tie the package to a source repository and to a real maintainer or organization. Second, look at that repository and see whether it shows recent, plausible activity. The result tells you who you are trusting when the server runs as a process under your account. It does not prove that the trust is warranted or what the server will do.